**Choosing a protocol version after MCP discovery**

Once a Model Context Protocol (MCP) client has called `server/discover`, as defined in version 2026-07-28 of the specification, it should select the protocol version for its later requests from among those the server says it can handle. The server sends that set as an array of strings, for example `["2026-07-28"]`. Within the returned `DiscoverResult` object, this array is the `supportedVersions` field.